`availableModels` is a managed setting that Claude Enterprise admins use to restrict which models developers can select in Claude Code. It is one of two model governance controls on the plan. The other is the organization default model, which admins set from the admin console and which applies to chat and Cowork. Claude Console/API has no native UI for model governance; settings there are pushed to developer machines via MDM or config management.